The Drata plugin for Claude has four delete tools on its Claude marketplace listing: `Drata_deleteEvidence`, `Drata_deleteEvidenceArtifact`, `Drata_deleteRisk` and `Drata_deleteVendor`. Going by their names, they remove evidence, an evidence artifact, a risk and a vendor from the Drata platform. Two of the four concern evidence, with the evidence artifact getting a delete tool separate from the one for evidence.